An event planner's agent produces seating charts and schedules on the company's own server, and they end up scattered across subfolders. The developer currently runs a search for recently changed files, but wants everything final in one folder.

With self-hosted sandboxes in Claude Managed Agents (beta), the method is to state a directory's full path in the agent's system prompt. The worker, which runs the agent's tools on her server, must be able to write there with its file tools. Two kinds of location qualify:

* A directory inside the working directory, such as `/workspace/outputs` when the working directory is `/workspace`.
* Any other directory, but only with an SDK worker and only after adding it to `allowed_roots` in Python, `allowedRoots` in TypeScript or `AllowedRoots` in Go.

She runs the `ant` CLI worker, so she writes: "Save final deliverables in `/workspace/outputs`."